Naming someone with an address on another company's domain as the person to reach about security won't meet Anthropic's requirement. That contact has to be on the applying company's own email domain and reachable 24/7. The person who fills in the form has a separate task, which is providing a selfie and a government ID unless their identity was verified in the Verification Portal before. Both the security contact and this identity check belong to the application that a Claude customer opens from a vendor's link.